**Asking an environment's queue for work or for statistics**

Asking an environment's work queue for an item can return `None` in the Anthropic Python SDK, so code should check the result before using it as a `BetaSelfHostedWork`. The beta method with this `Optional[BetaSelfHostedWork]` result is `client.beta.environments.work.poll`, which maps to a GET on `/v1/environments/{environment_id}/work/poll`. When the goal is statistics about the queue, delivered as `BetaSelfHostedWorkQueueStats` from a GET on `/v1/environments/{environment_id}/work/stats`, the method to call is `client.beta.environments.work.stats`.

```python
# client: Anthropic Python SDK client; params: request parameters
queue_stats = client.beta.environments.work.stats(environment_id)

item = client.beta.environments.work.poll(environment_id, **params)
if item is None:
    print("poll returned None")
```